Two kinds of error turn up while a developer automates the setup of a climbing-gym booking assistant: the login that builds the agent can't handle service accounts, and the powerful login is the wrong one for the agent. The Anthropic Terraform provider (`anthropics/anthropic`, in beta) needs a different credential on the Claude API for each kind of resource.

Organization resources, such as `anthropic_workspace`, `anthropic_service_account` and `anthropic_federation_rule`, need an organization-level credential, for example a login with the `org:admin` scope. Claude Managed Agents resources, such as `anthropic_beta_agent` and `anthropic_beta_environment`, need a credential that acts in a single workspace, for example a plain `ant auth login`.

The developer sorts the gym's resources into those two groups and gives each group a provider block with the matching credential.